The "Share" button in a Claude Security project gives organization members one of three roles on that project. Full lets a member manage findings (the vulnerabilities Claude reports), settings, and who has access. Triage lets a member view findings, update their status, and start fixes. View is the third role. A project can also be shared with the whole organization. Claude Security is Anthropic's codebase vulnerability scanner, in beta on Enterprise plans.